**What is SpecSheriff, the plugin in the Claude marketplace, actually for?**

SpecSheriff is a plugin for spec-anchored development, meaning a way of working in which a project's specification, its tests and its code are kept tied together. Its marketplace listing describes it as "the skills, the SpecSheriff guidelines and the SpecSheriff tools that hold a specification, its tests and its code to one another." So the plugin supplies three kinds of things: skills that Claude can load for particular jobs, a set of guidelines, and tools. Together they are meant to keep the three artifacts, spec, tests and code, bound to each other.